Where does the API key go in a cURL command sent to the Claude API? It travels in a request header, as the header's entire value. That header is `x-api-key`, written in cURL like this:

```bash
-H "x-api-key: $ANTHROPIC_API_KEY"
```

Here `ANTHROPIC_API_KEY` is a shell environment variable set beforehand with `export ANTHROPIC_API_KEY="your-api-key"`. The flag sits beside two required headers, `Content-Type: application/json` and `anthropic-version: 2026-10-21`. Keys scoped to the whole organization also need an `anthropic-workspace-id` header on every request except those to the Admin API, where it is refused.